The close packet is the set of files that the month-end-prep skill, part of Anthropic's Small Business plugin, exports in Step 8 of its workflow. It consists of two files named after the month being closed:

```
close-packet-[YYYY-MM].xlsx
close-packet-[YYYY-MM]-summary.pdf
```

The first is a spreadsheet workbook and the second is a one-page summary. The skill tells Claude to save both to the Desktop, or to a path the user specifies, and then to confirm the file locations.